# Parent and children of `anthropic.messages.tool_runner`

`anthropic.messages.tool_runner` represents the Messages tool runner, the Anthropic SDK helper that runs your tools and sends their results back to Claude. In an OpenTelemetry trace, its parent is the span that your application started, such as `answer_question`, which is the root. Its children come one after another: `anthropic.messages.create` client spans for the requests and `anthropic.custom_tool_use` spans for your tools. A run with one `get_weather` call has three children: a request, `anthropic.custom_tool_use get_weather`, and a second request.